Tomás leads marketing at a running-shoe company. Some searchers type the company's name, others type general phrases about trail shoes, and some searches could be read either way. He must decide where to push for growth in unpaid search, and he is wary of any report that overstates what the data shows.

In Automations.app's Search Console Skills plugin, from the Claude marketplace, the skill for this is `sc-brand-portfolio-strategy`. Its listing says that it assesses three query cohorts, meaning groups of searches: brand, non-brand and ambiguous. The purpose of that assessment is to choose an organic-search growth strategy. Two limits are part of the description. The skill does this without claiming hidden queries, and without claiming incremental lift. Tomás therefore gets a strategy built on the three cohorts, with neither of those claims attached.